Either the list can't be read or the ID doesn't match: those are the causes to check when a self-hosted Claude Managed Agents server on the `bedrock` provider fails to find a newer model. A different ID in Amazon Bedrock's listing is fixed by mapping the model ID. For an unreadable model list, look at `inference.list_models` and the list permissions. In both cases the symptom is that saving the agent fails with `model is not supported`.